**Q: My old Admin API key can't read Access Transparency events. I thought Admin keys worked for this?**

They do, provided the key was created at the right time. Access Transparency events, the records of Anthropic personnel viewing your covered content, live on the Compliance API Activity Feed, and two kinds of credential can read that feed: a Compliance Access Key or an Admin API key.

An Admin API key made before the Compliance API was turned on can't read the feed, which would explain your result. The working order is:

1. Turn on the Compliance API.
2. Create a new Admin API key after that, or use a Compliance Access Key.
3. Read the Activity Feed with that key.